**Fresh plugins on a frozen binary**

Mei publishes internal plugins for her company's data team and ships fixes weekly. The fixes never reach cloud sessions on the company's own machines, so she has been asking operations to rebuild the image each time. Operations deliberately holds Claude Code itself on one version and won't loosen that.

Those machines are Claude Code self-hosted runners (public beta on Team and Enterprise plans). On them, plugin marketplaces don't auto-update, just as the sessions' Claude Code binary doesn't. One variable in the runner's environment changes this for plugins alone:

```
FORCE_AUTOUPDATE_PLUGINS=1
```

With that variable set, plugins auto-update while the Claude Code binary stays pinned. Mei's plugins can move forward, and operations keeps the version it chose for the fleet.